**Changing your selection after pressing `Enter` while Claude works (JetBrains IDEs)**

Suppose Claude is busy in a Claude Code session connected to a JetBrains IDE. You highlight a function, type a follow-up, press `Enter`, and then highlight other code. The follow-up goes with the function, because the selection is fixed when `Enter` is pressed and later selections don't replace it. This is how Claude Code handles selection context when you queue a message while Claude works.